Local MCP servers, the kind launched as a command on an engineer's own machine, are blocked in Claude Code when the organization's allowlist contains nothing but URL entries. A platform team that approves only its deployment servers with `{ "serverUrl": "https://deploy.example.com/*" }` gets this result. The setting that holds such entries, naming each approved server by URL, is `allowedMcpServers`.